Identical project ID, identical tag value, several rows: this pattern comes from the request itself and is expected. Either the request groups by another dimension, which yields a row per combination, or it divides the range into periods, which yields a row per period. In the beta Usage and Cost Analytics API on Claude Platform (header `analytics-usage-cost-2026-08-24`), the parameter behind the periods is `time_bucket_width` (Java, PHP: `timeBucketWidth`; C#, Go: `TimeBucketWidth`).